Sofia is a graduate student whose lab uses a Python agent to organize experiment logs. She wants to move it to the current Anthropic package, and she also wants her labmates to get the same one when they set up from the shared dependency file.

The package she needs is the Claude Agent SDK, the new name of the Claude Code SDK. In a Python project she removes the old package and then installs the new one:

```bash
pip uninstall -y claude-code-sdk
pip install claude-agent-sdk
```

If `claude-code-sdk` appears in `requirements.txt` or `pyproject.toml`, she replaces it with `claude-agent-sdk`, which takes care of her labmates' setups. The remaining steps are changing imports from `claude_code_sdk` to `claude_agent_sdk` and reviewing the v0.1.0 breaking changes, including the rename of `ClaudeCodeOptions` to `ClaudeAgentOptions`.